Bucket stores and directory stores behave differently once a self-hosted Claude Managed Agents server moves its Files API, a preview feature, to another store. A bucket that was used earlier can still be read, provided the server has access to it. A directory that was used earlier cannot: its files return a `500` error, and they keep doing so until the server is changed back to that directory.